`latest` is a valid `version` value for any Agent Skill entry in a Claude Messages API request, whether the Skill is Anthropic's or custom. Agent Skills are folders of instructions, scripts, and resources that extend Claude. Pinning uses a different format per source: Anthropic Skills have date-based versions such as `20251013`, and custom Skills have version IDs such as `skver_01AbCdEfGhIjKlMnOpQrStUv`. A pinned Anthropic entry in the Python SDK has this form:

```python
{"type": "anthropic", "skill_id": "pptx", "version": "20251013"}
```